**A 400 that says "cannot be modified"**

A storage layer that re-wraps long lines or cuts text to a maximum length can alter Claude's reasoning before it is sent back. In a preserved thinking conversation, where earlier `thinking` blocks are replayed to the Claude API, any difference from the returned text triggers a 400 reading "cannot be modified". A summary in place of the original has the same result. Saving and resending the exact bytes prevents the error, which is separate from the history-edit patterns and is called `thinking_modified`.